Two colleagues at a travel-booking company argue over a single "latency" number. One wants to rank models fairly, and the other wants to know how long a customer would really wait on a bad day. The number they have blends both.

Anthropic's eval-audit-and-sweep skill resolves this in its audit checklist by keeping both views in separate fields. Each trial's record should hold the number of attempts, the total wall-clock time including retries and backoff, and the reason each failed attempt failed. These sit apart from the clean measures: time-to-first-token (TTFT), time-to-last-token (TTLT) and output-tokens-per-second (OTPS). The clean metrics are for comparing models, and the wall-clock figure shows what a real user would experience. Merging them into one value makes it impossible to tell which is which.